Mem, an AI notebook listed in the Claude Marketplace, lets a user work with their notes by making requests to Claude once it is connected. Its listing names five kinds of request: searching the notebook for context, capturing and recalling ideas, saving chats into new notes, editing and updating living docs, and organizing the AI workspace.